**Our MCP server draws diagrams, and I read that `mcp-client-2026-09-15` is the modern header. Why do no pictures come back through the Claude API?**

That header is not the one with image support. Of the MCP connector's beta versions, only `mcp-client-2026-11-21` delivers images from MCP tools; `mcp-client-2026-09-15` and `mcp-client-2025-11-20` do not. Replace your current header instead of adding to it, because `mcp-client-2026-11-21` paired with another `mcp-client` header returns a 400 error. In the Python SDK:

```python
betas=["mcp-client-2026-11-21"]
```

Confirm that your platform accepts this header. Even with it, the API leaves some images out, so your code should not assume that every image a tool produced appears in the response. An image reaches Claude before your code can inspect it and can contain text meant to steer Claude, so connect only servers you trust.